A **Channels** list with no **legacy Claude in Slack** markers does not prove that every setting has moved to Claude Tag. One entry can be on **Legacy (disabled)** with no marker to reveal it, so its **Claude Tag version** must be inspected on its **Advanced** tab and changed to **New** when needed. That entry is the **Slack** row, whose page an admin reaches in the Claude Tag admin settings at **Claude's access > Channels > Slack**.